Claude Opus 4 and Claude Sonnet 4 are Claude models with extended thinking capabilities, launched on May 22, 2025. Extended thinking is the step-by-step thinking that appears in `thinking` block output. For Claude 4 models, the default is to return a summary of Claude's full thinking process. The full thinking is also returned, but encrypted, in the `signature` field of the `thinking` block.